A solo developer runs a study-flashcard app on Claude Opus 4.8 and assumes that a cheaper model would mean accepting smaller textbook uploads or shorter decks. She lines up the alternatives to see what she'd give up.

Size limits are not the trade-off. These five models all have a 1M-token context window and a 128K-token maximum output on the synchronous Messages API. Base prices per million tokens differ:

| Model | Input | Output |
| :-- | :-- | :-- |
| Claude Fable 5.2 | $8 | $40 |
| Claude Opus 4.8 (legacy) | $5 | $25 |
| Claude Opus 5.6 | $4 | $20 |
| Claude Sonnet 5.6 | $2 | $10 |
| Claude Haiku 5.5 | from $0.10 | from $0.50 |

Only Claude Fable 5.2 costs more than her present model; even Claude Opus 5.6, the current Opus, is cheaper. The Claude Haiku 5.5 figures are starting prices.